A deployment that should move along with new versions of its agent needs an explicit setting in the Anthropic Terraform provider. Leaving the version unspecified captures whatever is latest at creation time, or at the time the agent `id` is changed, and the deployment stays pinned to that. To follow new versions, the `anthropic_beta_deployment` configuration assigns the agent's `version` to the attribute `agent.agent.version`, which sits beside `id` in the inner `agent` object.